# Comparing the Four Models on the Claude Platform

Anthropic presents the Claude Platform as the place to build frontier agents. Its description of the offering is "Frontier models, harnesses, context management, and infrastructure designed to work together." The model lineup has four entries: Fable 5.1, Opus 5.5, Sonnet 5.5 and Haiku 5.5.

Each model comes with a role, in Anthropic's words, and two kinds of work it is meant to suit.

| Model | Anthropic's description | Suited to |
|---|---|---|
| Fable 5.1 | "Next generation intelligence for long-running agents" | Multi-day autonomous projects; expert-level work for frontier research |
| Opus 5.5 | "Daily driver for agentic coding and enterprise work" | Long-horizon coding and large migrations; multi-step agents across enterprise tools and data |
| Sonnet 5.5 | "High-performance model for coding and agents" | Everyday coding and developer loops; customer-facing agents and multi-tool workflows at scale |
| Haiku 5.5 | "Fastest, most cost-effective model" | Real-time, latency-sensitive product experiences; sub-agents inside larger multi-model systems |

Prices are quoted per MTok, meaning per million tokens. Three of the models list a single set of rates, while the rates for Haiku 5.5 vary with prompt length.

| Model | Input | Output | Cache read | Cache write |
|---|---|---|---|---|
| Fable 5.1 | $10 / MTok | $50 / MTok | $0.25 / MTok | $12.50 / MTok |
| Opus 5.5 | $4 / MTok | $20 / MTok | $0.20 / MTok | $5 / MTok |
| Sonnet 5.5 | $2 / MTok | $10 / MTok | $0.10 / MTok | $2.50 / MTok |

The two cache columns are the prompt caching prices, and the read price differs from model to model. These figures reflect a 5-minute TTL (time to live). Anthropic also offers extended prompt caching, which these figures do not describe.